**Q: Our Claude Mythos 5 requests reuse a long prompt. What do I pay to cache it and to read it back?**

Prompt caching on Claude Mythos 5 has three prices, each per million tokens (MTok):

| Operation | Price on Claude Mythos 5 |
| :-- | :-- |
| Cache read | $1 / MTok |
| 5-minute cache write | $12.50 / MTok |
| 1-hour cache write | $20 / MTok |

Both writes cost more than ordinary input, which is $10 / MTok on this model, while a read costs 10% of that base input price. Don't copy the 10% ratio to every Claude model, because the cache read rate varies: Claude Mythos 5.2, for example, charges 2.5% of its base input price for a read.